**Design note: repository files as instructions in Claude Managed Agents (beta)**

**Context.** A coding agent works in a cloud environment with a mounted GitHub repository and an MCP server whose tools can change data. Repository files and MCP results are untrusted input when someone outside the team can write them. Such text can direct the agent to use its powerful tools, a group that covers `bash`, `write`, `edit`, the two web tools, MCP and custom tools that write or send data, and any tool using a credential.

**How files become instructions.** There are two paths, and both depend on the `read` tool.

1. An agent that has `read` loads skills from the mounted repository's `.claude/skills` directory. They act as agent instructions, and no review step comes first.
2. In a cloud environment, reading a file can also load `CLAUDE.md` and `AGENTS.md` as instructions. They come from the file's directory and each parent, stopping at the sandbox's working directory. Files that they reference with `@` and a path, such as `@docs/setup.md`, load too, as far as five references deep. A reference may point to any place in the sandbox, `@/etc/hosts` for example.

Disabling `read` is the only setting that stops the `CLAUDE.md` and `AGENTS.md` loading.

**Decisions.**

- Mount only repositories the team trusts.
- Handle any repository, package or archive that outsiders can write as untrusted input.
- Enable just the MCP tools the agent needs.
- Set the `always_ask` permission policy, which holds a call for approval, on each writing MCP tool whose changes are irreversible. Use it also where text in a tool result should not suffice to make the tool run.